Five Claude Code tools are blocked by the HIPAA settings example in anthropics/claude-code because they send content off the computer. They are Artifact, ShareOnboardingGuide, SendUserFile, WebFetch, and Projects, which uploads files to a claude.ai project. The same part of the file takes away bypass permissions mode and stops Claude from reading or editing credential files and folders with its own file access. All of this sits under the `permissions` key of `settings-hipaa.json`.